**Closing the other-provider gap in server-managed settings**

A Claude Code session that uses Amazon Bedrock or another non-Anthropic provider doesn't fetch your server-managed settings, so it would run without them. To refuse such sessions on a remote machine used for Claude Desktop SSH sessions, restrict the provider in that machine's managed settings with `allowedProviders`:

```json
{
  "allowedProviders": ["anthropic"]
}
```

The restriction reaches Claude Code started from a terminal on the machine too. It doesn't stop every session that lacks your settings, since credentials that don't fetch them still let a session start.